The `diagnostics` object on a Claude API Messages request determines whether cache diagnostics stores that request's fingerprint. Since September 9, 2026, a request that sends only the `cache-diagnosis-2026-04-07` beta header is accepted, but nothing is stored for it. A later turn whose `previous_message_id` points at that request reports `previous_message_not_found`. Include `diagnostics` on every turn, and set this value on the first turn:

```json
"previous_message_id": null
```